Nevis, also called Nevis Wealth, is an AI platform for wealth management that helps financial advisors automate administrative tasks end-to-end. Its customers are wealth management firms in the US, and the Registered Independent Advisors it supports collectively manage more than $50 billion in client assets. Anthropic's customer case study on Nevis lists it as a small financial services company located in Europe that builds on the Claude Platform.